# `/clear` and `/compact` Compared: Managing the Context Window in Claude Code

The context window is the maximum amount of text the model can consider at once. Claude Code displays a live indicator of how full it is. A full window harms quality, because Claude can no longer see the oldest parts of the conversation clearly. Two commands keep the window under control, and they treat the history differently.

| | `/clear` | `/compact` |
| --- | --- | --- |
| Effect on chat history | Wipes it and starts fresh | Summarizes it into a short recap |
| What remains | `CLAUDE.md` and project files | The essential context, as a summary |
| When to use it | Starting a new task | Continuing a long task |

**`/clear` discards.** Only the chat history is removed, so the project's files and `CLAUDE.md` stay available. Clearing at every task switch does more for quality and cost than any other single habit, since each earlier message is resent, and paid for, on every turn. The command cannot be undone. Anyone who might still need something from the history should copy it out first or run `/compact` instead.

**`/compact` condenses.** It frees space while preserving what the task depends on, which fits the middle of a job that has to keep going. Claude Code also compacts automatically when the conversation gets close to the limit, so a hard wall is rare.

**Choosing between them.** Read your next prompt as though the session were brand new. "Write a migration that adds an email column to the users table" makes sense without history, so run `/clear` first. "Try the second approach we discussed" depends on the conversation, so use `/compact` if space is short.